After hours of discussing a warehouse reorganization with Claude, an operations manager finds his decision doc perfectly clear. He worries that this is only because he and Claude both know the backstory, which the shift supervisors reading it will lack.

Stage 3 of Anthropic's doc-coauthoring skill, kept in the anthropics/skills GitHub repository, addresses this worry. The stage is called Reader Testing, and its goal is to test the document with a fresh Claude instance, named "Reader Claude," that has no context bleed from the authoring conversation. Reader Claude works from the document rather than the discussion behind it. The purpose is to catch blind spots: things that make sense to the authors but might confuse others. The skill has Claude explain this to the user at the start of the stage, saying that testing will show whether the document actually works for readers.